An operations engineer attaches an incident-response plugin to a running agent before the deploy job has finished copying it to disk. Nothing throws, but the plugin isn't among those loaded.

With the TypeScript Agent SDK, `reloadPlugins()` can resolve without `held: true` while a folder from `addPlugins` is still absent from `result.plugins`. If the folder doesn't exist or its plugin failed to load, `result.error_count` is `1` or higher. The folder stays part of the session anyway, so after fixing it he reloads without listing it again:

```typescript
// q is the running query
const result = await q.reloadPlugins({
  addPlugins: [{ type: "local", path: "/opt/ops/plugins/incidents" }]
});

if (result.error_count >= 1) {
  // fix the folder first, then:
  await q.reloadPlugins();
}
```

This applies with Agent SDK v0.3.301 or later and Claude Code v2.1.301 or later; an older executable ignores `addPlugins` altogether.